**`fallback` content blocks**

A `content` block with `type: "fallback"` marks a switch point in a Claude Messages API response that used refusal fallbacks (the beta `fallbacks` parameter, which re-runs a declined request on another model). There is one block per model that ran and declined in this turn. Its `from.model` names the model that declined, and its `to.model` names the one that continued. With the JSON in `response`:

```bash
echo "$response" | jq -r '.content[] | select(.type == "fallback") | "\(.from.model) declined; \(.to.model) continued"'
```